An Admin API key on Claude Platform works with the APIs that manage and report on an organization, such as the Admin API and the Compliance API. It can't call Claude. The platform has two kinds of API key, and the other kind, the Developer API key, is the one that works with Messages and the rest of the APIs that call Claude.